**Building a Google Cloud address for session events**

To reach a Claude Managed Agents session's events (beta) through Google Cloud, start from the ordinary API path, `/v1/sessions/$SESSION_ID/events`, and put a prefix in front of it. That prefix holds the project, the location `global` and the workspace ID, and it ends in `/invoke`. On the host `claude.googleapis.com` the result is:

```
https://claude.googleapis.com/v1/projects/$ANTHROPIC_GOOGLE_CLOUD_PROJECT/locations/global/workspaces/$ANTHROPIC_GOOGLE_CLOUD_WORKSPACE_ID/invoke/v1/sessions/$SESSION_ID/events
```

This is the List Events endpoint for Google Cloud (Anthropic managed).